**Troubleshooting: one compaction routine, three different preserved-thinking patterns**

*Symptom.* A Python application on the Claude API shortens long conversations on the client. Afterwards, replayed `thinking` blocks fail the prefix check, which requires the conversation before a block to be unchanged on models such as Claude Fable 5.1. The diagnosis header says `tail_kept` for one conversation, `compaction_summary` for another, and `unknown` with `kind=blocks_replaced` for a third. The relevant code, with the application's own `summarize` function, combines these two expressions:

```python
summarize(messages[:-k])
messages[-k:]
```

*Explanation.* These can all be one bug. For a summary followed by a verbatim tail, the pattern word varies with how much history was removed. Identify the cause from the kind, `blocks_removed` or `blocks_replaced`, together with the attribution lines from the `prefix_diff.py` script. That script uses the header's pattern vocabulary, and its `--scan` option flags code like the above as a heuristic lead.

- `messages[i..j] removed` with `messages[0]` intact matches `tail_kept` (`blocks_removed`). A run of older turns is gone while the first message and the newest turns remain verbatim. Keep-first truncation looks the same.
- `messages[i..j] replaced by 1 message(s)` matches `compaction_summary` (`blocks_replaced`). A shorter summary sits in place of the older turns, and the tail is intact.

*Resolution.* The thinking in the retained turns can verify only behind an on-demand compaction block, which needs the `compact-2026-09-04` beta. Without the beta, set `prefix_mismatch_behavior` to `drop_block` from the compaction onward, so that failing blocks are dropped, or strip that thinking as a recorded decision. Never do so in the middle of a tool round. Simple compaction is another route: replay nothing older than the summary. Measure the effect, decide, and record the choice.